Friday's release plan at a job board is a single configuration change: every résumé feedback request, across all of its busiest markets, flips from Claude Sonnet 5 to Claude Opus 5.6 at noon. The requests go to the Claude API, and the volume is heavy.

The plan should become a ramp. On the Claude API, move heavy traffic to Claude Opus 5.6 gradually instead of all at once, whichever model you are leaving. The job board could route one market to `claude-opus-5-6` first and add the others in stages. Testing in a development environment comes before any production traffic moves. That test matters because requests that work on the current model can return a 400 error on Claude Opus 5.6 when only the model ID changes.